An HR administrator who wants every manager to follow the same review process can publish the company's performance framework as a skill in Claude Cowork. The result is a /manager-review skill that each manager runs. Claude Academy teaches this workflow in its use case called "Performance review administrator", which has a listed time of roughly 10 minutes.